Only a `next_page` of `null` marks the end of a list in Anthropic's Safety Cases API (beta, Compliance API). While the field holds a value, send that value as `page` in the next request. A page can be short, or empty, and still have `next_page` set. The rule applies both to Safety Cases and to Safety Notices, the messages that Anthropic sends about cases or about your organization.